**Q: I've been asking Claude to draft agent configs for my Claude Code plugin, and I'm never sure what to put in the request. What should a good one contain?**

The AI-Assisted Agent Generation Template in the plugin-dev plugin's agent-development skill (anthropics/claude-plugins-official) gives four tips for the request you send to Claude. First, be specific in the request: name the task, such as reviewing pull requests for TypeScript type safety. Second, include triggering preferences, meaning when the agent should activate. Third, mention project context, for example that the project uses React and TypeScript. Fourth, define output expectations, such as recommendations with file names and line numbers. The template pairs each tip with a sample request under the heading "Tips for Effective Agent Generation".